**Which Claude connector makes booking, RSVP and order forms**

Booking appointments, taking orders, gathering RSVPs, registering people and generating leads each call for a different form. So do quizzes, assessments, evaluations, feedback, requests, applications and intake, along with surveys and research questionnaires. All of these appear among the forms that can be built inside Claude with the Jotform connector, whose Claude marketplace listing names them and adds that more types are available.